**Why Claude Code rejects a plugin marketplace's name**

A plugin marketplace can be refused by Claude Code because of what it is called. If the name imitates an official one, the error is `Marketplace name impersonates an official Anthropic/Claude marketplace`. Respelling a protected name does not get around the check, since Claude Code answers `"<name>" is another spelling of "<reserved>", a reserved marketplace name`. Using the protected name itself leads to `Cannot add marketplace "<name>": Claude Code reserves this name and cannot register a marketplace under it`. These protected names are called reserved names.